The `data-consolidate` skill is the foundation layer of Anthropic's Claude for Manufacturing plugin. Data-dependent skills read its dataset by default instead of going back to raw sources, and it is the only place where sources are joined and key mismatches classified. The words "by default" are exact: three skills also read a raw export, and the skill says they are right to. The dataset carries no high-frequency sensor trace, and a normalized value is not always the value as recorded. Details are in `shared/contracts/consolidated-dataset.md`, under *What this dataset is authoritative for*.